**We don't want to host a config server for Claude Desktop on third-party (3P). Can Anthropic hold the settings for us, and how would they get to each person?**

Yes, that is how the Enterprise Admin Console works. The configuration for Claude Desktop on 3P lives in your organization's settings on claude.ai, and Anthropic hosts them. Delivery depends on sign-in: every user signs in to the app with their work account, and the app then downloads the settings that apply to that user.

Compare this with configuration on the device, where the settings are kept in an MDM profile or registry policy, in a local file, or on a bootstrap server, and the app reads them at launch or fetches them from that server.